**Where does Deepgram's engineering leadership think AI agents go next? Fully hands-off?**

Not hands-off. Kris Efland, Deepgram's VP of Engineering, forecast a wider role for agents with people still involved. In Anthropic's case study on Deepgram he said: "The future is agents driving not just code authoring but infrastructure, deployment, testing, and support triage, with humans in the loop to defend product integrity as non-negotiable." The statement is Efland's own prediction, and it adds four areas to code authoring while treating human oversight as fixed. Deepgram's practice at the time matched the second half of the forecast, since the study reports that every production change carried human sign-off.